Hana's security team ships a plugin with a hook that stops Claude from taking certain actions. A teammate moved one of the hook's bulky files into the repository's large-file storage, and afterward Claude did something the hook should have prevented.

Claude Desktop on 3P doesn't fetch files that a plugin marketplace repository keeps in Git Large File Storage (LFS). It installs a placeholder where the real file should be. The **Plugins** page can then show the warning "Some plugin files couldn’t load".

The risk is what Hana saw: a hook that depends on the file stops working, and that can let Claude take the actions the hook exists to block. For plugins distributed through a marketplace, files belong in the repository as regular files, so Hana asks the repository's owner to take the hook's file out of LFS.